**Knowing what success looks like**

Amara is writing tests for an internal tool at a publishing house. The tool takes departing editors out of the company's Anthropic organization, and she needs a realistic mock reply so that the tests never touch real accounts.

The tool calls the Claude API's Remove User endpoint, `DELETE /v1/organizations/users/{user_id}`, one of the beta organization endpoints. When the call succeeds, the status is HTTP 200 and the body is a JSON object with three fields: `type`, `user_id` and `id`. Her mock can reproduce this shape:

```json
{
  "id": "user_01WxYzAbCdEfGhJkMnPqRsTu",
  "type": "user_deleted",
  "user_id": "user_01WxYzAbCdEfGhJkMnPqRsTu"
}
```

The `type` is always `"user_deleted"`. The `id` field is deprecated and always repeats the value of `user_id`, so Amara's assertions check `user_id`.